The Lightfield plugin for Claude gives users access to their Lightfield CRM (customer relationship management system) directly from Claude. According to its Claude marketplace listing, it supports three kinds of action: searching, creating and updating. Those actions apply to six kinds of data, namely accounts, contacts, opportunities, notes, tasks and lists. All of this is done through natural language.